**Q: My ranking holds at the weights we agreed on, but I suspect nudging them would reorder it. Does that still count as a result?**

Not by the standard of the trade-study-report skill in the Claude for Manufacturing plugin. The skill holds that if a trade-study ranking stands only at exactly the criterion weights as typed, "it isn't a finding. It's an artifact of where the sliders happened to sit." The sliders in that phrase are the weights. To learn which case you have, the skill relies on the sensitivity analysis, which varies the weights over a plausible range and recomputes the ranking. That step is what separates a real finding from an accident of the chosen weights.